**`Text`, `Markdown` and `Link` in Claude Code mods**

`Text`, `Markdown` and `Link` are the three interface elements with which a Claude Code mod puts words on screen. `Text` draws a string that the mod styles itself. `Markdown` is for content that is already formatted, and it takes that content in `text`, not in `children`. `Link` is for a URL. In JavaScript:

```javascript
Text({ bold: true, children: ['bold'] })
Markdown({ text: '## Release notes' })
Link({ href: 'https://code.claude.com/docs', label: 'Claude Code docs' })
```